**I'm new to Claude Managed Agents. How do I make a memory store, and how do I see the ones I already have?**

Both operations use the same path, `/v1/memory_stores`, with different HTTP methods. A memory store is workspace-scoped memory that persists across sessions.

To create one, send `POST /v1/memory_stores` (CreateMemoryStore). It takes `name`, `description` and `metadata`. An example body:

```json
{"name": "project-notes", "description": "Notes kept across sessions"}
```

To list stores, send `GET /v1/memory_stores` (ListMemoryStores). It accepts `include_archived`, which brings archived stores into the results, along with `created_at_gte` and `created_at_lte`, which bound the creation time from below and above.

These endpoints are in beta, so raw HTTP requests need the header `anthropic-beta: agent-memory-2026-07-22`.